# Worked example: turning a Microsoft Foundry endpoint into Claude Code configuration

A developer has this Microsoft Foundry endpoint and wants to identify it to Claude Code:

```text
https://my-resource.services.ai.azure.com/anthropic
```

**Step 1: choose one variable.** `ANTHROPIC_FOUNDRY_RESOURCE` takes a resource name, and `ANTHROPIC_FOUNDRY_BASE_URL` takes the complete URL. Claude Code accepts one or the other, never both.

**Step 2: test candidates for the resource variable.** The value must be 2-64 letters, digits and hyphens, with no hyphen at either end.

| Candidate | Result |
| :- | :- |
| `https://my-resource.services.ai.azure.com/anthropic` | Refused, because it is a URL |
| `my-resource.services.ai.azure.com` | Refused, because it is a host name |
| `my-resource-` | Refused, because it ends with a hyphen |
| `my-resource` | Accepted |

The developer sets `ANTHROPIC_FOUNDRY_RESOURCE` to `my-resource`.

**Step 3: switch later if the full URL is preferred.** The developer sets `ANTHROPIC_FOUNDRY_BASE_URL` to the endpoint, deletes `ANTHROPIC_FOUNDRY_RESOURCE`, and restarts Claude Code.

**Step 4: consider the deployment name.** Claude Code writes a `[claude-code:unrecognized_model]` diagnostic line for model IDs it doesn't recognize, but skips it for provider IDs that it resolves to a known model. A Foundry deployment name that contains a Claude model ID is one of those. The same holds on other providers for Amazon Bedrock `us.anthropic.claude-...` IDs and for Google Cloud's Agent Platform IDs with an `@` version suffix. A Bedrock application inference profile ARN is judged by the model behind it, and an ARN that can't be resolved, a mistyped one for instance, gets no line.